Code that processes a streamed Claude API response receives content block updates in pieces called deltas. Two kinds are named in the evaluation set of the Claude Cookbook RAG (retrieval augmented generation) guide of July 2, 2024. One is `text_delta` and the other is `input_json_delta`. Either kind arrives inside the same streaming event type, `content_block_delta`.